**Should I strip invisible characters from Claude responses?**

*I've always understood text watermarks to be zero-width characters slipped between words. I assume Claude's is the same, so I'm planning a cleanup filter for my parser and padding my token estimates. Correct?*

That assumption doesn't hold for Claude. Anthropic's text watermark, the mark carried by text from supported Claude models, inserts no hidden characters into the output. A filter written to catch invisible watermark characters would have none to find, and your parser needs no protection from them.

The padding is unnecessary too, because the watermark adds no tokens. You can estimate response length for Claude API calls without reserving anything for the watermark, and your response handling can stay as it is.